**Telling whether Zapier is signed in yet**

Seeing only the `authenticate` and `complete_authentication` tools means the Zapier platform connection has not been made. The remedy is an authorization URL from the platform's Zapier authentication tool, which the business owner opens and completes in a browser; the remaining Zapier tools then appear without further action. Individual apps like QuickBooks are still unconnected at that point, because each app has its own later step. The probe that reveals this state, used first by the build-connector skill in Anthropic's small-business plugin, is a `ToolSearch` call for `discover_zapier_actions`.